An analyst at an investment firm, Hiro, is looking at a private company that appears to sit inside a chain of parent and sister firms. He needs to learn who stands behind it and who it deals with, and he wonders whether a Claude plugin has anything aimed at those relationships.

Among its 24 tools, Dun & Bradstreet's D&B Risk Analytics plugin in the Claude marketplace lists four whose names point at exactly that: RACorporateLinkageTool, RAUltimateBeneficialOwnerTool, RAControlAndOwnershipTool and RACounterpartiesTool. Their names cover links between companies, ultimate beneficial owners, control and ownership, and counterparties. This fits Dun & Bradstreet's description of the plugin, which says its risk workflows use relationship-aware business context from the D&B Commercial Graph™. The listing supplies the four names, not descriptions of their outputs.